`terminal_type`, `customer_type`, `subscription_type` and `is_remote` are the four fields that split an actor's day into separate records in the Claude Code Analytics API. An actor is a user or an API key. Each record covers one actor and one combination of those four values, so the same actor can appear several times in the results for a single day. Adding up an actor's records gives its daily totals.